Every agent at a museum's collections department reaches the catalog's MCP server with one shared password, so the agent that drafts wall labels has the same rights as the one that edits loan records. The developer wants the MCP server to know who is calling.

Agent identity in self-hosted Claude Managed Agents provides that. The Managed Agents server signs a short-lived JSON Web Token (JWT) that names an agent and sends it with that agent's MCP calls. The receiver, meaning an MCP server or gateway, checks the JWT against public keys that the developer publishes. It can then give the label agent and the loans agent different access.

The rollout order matters. The developer first has the catalog's MCP server accept an agent's tokens, and only afterward has that agent start sending them. In the reverse order, the agent's calls can fail.